Priya runs marketing for a small furniture brand and asks Claude for slide decks most weeks. She gets good results, but only after pasting a long brief about fonts and spacing and then going several rounds on the layout. Each new chat starts from zero.

A Claude Skill fits her situation. Claude can produce high-quality visual design when it has clear instructions and examples, but getting there routinely often takes detailed prompting and iterative refinement, which costs time and fills up context. A Skill packages that process once so that it can be activated quickly in any conversation. Priya turns on code execution and file creation in Settings > Capabilities > Skills, tells Claude she wants a design skill, and describes the frameworks, standards and processes it should follow when designing outputs.